"I changed a user's setting this morning, so why is the add-in still showing the old one?" asks a helpdesk analyst at a logistics company that uses the Claude Office add-in. His manager adds a second question about who checks the user's identity.

The bootstrap guide in Anthropic's claude-for-msft-365-install plugin answers both, and the answer depends on how the setting is delivered.

Extension attrs, the per-user string attributes, refresh through the token cache with a lag of about one hour. Their authentication is passive, because the values arrive as Entra token claims.

A bootstrap endpoint, the HTTPS service an admin hosts to return per-user JSON, works differently. The admin controls refresh through `bootstrap_expires_at`. Authentication is active, meaning the endpoint itself must validate the JWT it receives. Control over refresh timing therefore comes with the work of checking tokens.